No copying and pasting is needed to give the `ant` CLI the key for your self-hosted Claude Managed Agents server. Open a second terminal in the Compose directory, reserve it for `ant`, and keep running `docker compose` in the first one. A `grep` finds the matching line in `.env` and `cut` extracts the value after the equals sign:

```bash
export ANTHROPIC_API_KEY=$(grep '^CMA_SERVER__API_KEY=' .env | cut -d= -f2)
```

The value that lands in `ANTHROPIC_API_KEY` is `CMA_SERVER__API_KEY`, the server API key.